**How Claude asks for approval of a connector action in a Slack thread**

Some connector actions cannot go ahead without your approval. As of October 14, 2026, Claude handles that in Slack threads by asking you privately, where refusing was the alternative. Everyone else in the thread only sees that it is waiting on you. The request offers two choices, which give the feature its name: the Allow once / Deny card, a Claude Tag addition in the Claude Code 2.1.300 release.